Each morning, a bakery wholesaler's ordering system emails the owner a roll call of the AI helpers handling flour, dairy and packaging. The developer needs a readable name and state for each one, without a hand-kept registry.

Claude Managed Agents (beta) lists a session's threads, one for each working agent, with a single Python call:

```python
for thread in client.beta.sessions.threads.list(session.id):
    agent = thread.agent
    label = agent.type if agent.type == "advisor" else agent.name
    print(f"[{label}] {thread.status}")
```

The loop labels a thread with `agent.type` when that type is `"advisor"`, and with `agent.name` in every other case. The full list includes the primary thread, so expect a line for it too.

By default, threads of every status come back. To narrow the roll call, add `statuses[]` to the request and repeat it for each status wanted, as in `?statuses[]=running&statuses[]=idle`.